**Code review: a script that launches the MCP Inspector to test an MCP App**

The script under review starts the MCP Inspector web client and prints a link for a browser on the same machine. The target is an MCP App, meaning a tool that carries UI.

```bash
HOST=0.0.0.0 npx @modelcontextprotocol/inspector &
echo "http://[::1]:6274/?serverUrl=$SERVER_URL&transport=sse"
```

**`HOST=0.0.0.0`.** The Inspector refuses to bind all interfaces unless `DANGEROUSLY_BIND_ALL_INTERFACES=true` is set. Please drop the setting. By default the Inspector binds `127.0.0.1` and accepts only the loopback origins for its port, and those defaults are security boundaries because the backend spawns processes. If another machine ever needs access, binding one specific non-loopback address is permitted without an opt-in.

**`http://[::1]`.** The Apps sandbox is gated by a `frame-ancestors` CSP, where a bracketed IPv6 literal is not a valid host-source. Use `127.0.0.1`, `localhost`, a hostname, or a LAN IPv4 address.

**Missing `autoConnect`.** This parameter is the required CSRF gate on deep links and must equal the per-launch session token. Pin the token with `MCP_INSPECTOR_API_TOKEN`. Also confirm that `$SERVER_URL` is `http:` or `https:`, since `javascript:` and `file:` values are rejected. Keep `transport=sse` if the server uses SSE, because the default is `http`.

```bash
MCP_INSPECTOR_API_TOKEN="$TOKEN" npx @modelcontextprotocol/inspector &
echo "http://127.0.0.1:6274/?serverUrl=$SERVER_URL&transport=sse&autoConnect=$TOKEN"
```

**Ports.** Should this script later run where ports must be forwarded, forward `6275` (the sandbox, `MCP_SANDBOX_PORT`) and `6278` (the app origin, `MCP_APP_ORIGIN_PORT`) with the web port. The app origin serves apps whose UI resource declares `_meta.ui.domain`.